A football analyst types one request, and `claude-opus-5-6` responds with three tool calls: the current roster, last weekend's score, and a season simulation that needs six minutes. The developer considers acknowledging the simulation in its own message and sending the two lookups afterward.

The Messages API's async tools don't call for that split. The usual rule of tool use still applies: all calls from one response are answered in the same message. That message holds three `tool_result` blocks: ordinary results for the roster and the score, and a running result for the simulation, meaning a block with `status: "running"`.

Claude can then use the roster and score right away. When the simulation ends, its outcome goes in a second `tool_result` block for that call. The simulation has to be a custom tool defined in the request, and `tools` must include the wait tool, `wait_20261101`.